Enterprise Admin API keys authorize requests to the Claude Enterprise project tag endpoints (beta), which label claude.ai projects with codes for cost reporting. The primary owner creates the key in claude.ai, and it has to come from the organization that holds the projects. A key's scopes are fixed at creation: no scope can be added to an Admin API key afterward, so request the complete set when the key is made.